**Undoing edits made by a background skill in Claude Code**

Git is the way to undo changes that a backgrounded `context: fork` skill made to files Claude hadn't previously edited in the conversation. Claude Code's session checkpoints don't capture the edits of a forked skill running in the background. Files that Claude had edited earlier in the conversation can still be restored, while the rest keep the skill's changes after running `/rewind`.